**How should I lay out a skill before uploading it?**

*First time giving an agent skills, and we're on a self-hosted Claude Managed Agents server. I have a `SKILL.md` plus a few helper files sitting loose. Also, can I start from the ready-made skills in the hosted guide?*

Put all of a skill's files in one top-level folder, with a separate folder for each skill:

```text
my-skill/SKILL.md
```

Your helper files belong inside `my-skill/` as well, not beside it.

As for the ready-made ones, no. The prebuilt skills that the hosted Skills guide uses in its examples aren't available on a self-hosted Claude Managed Agents server. Upload custom skills instead, and change any example you borrow from that guide so that it uses your uploaded skill in place of the prebuilt one.